Endpoints of the Claude Enterprise Analytics API live under `https://api.anthropic.com/v1/organizations/analytics/`. A cURL request to any of them passes the Analytics API key in the `x-api-key` header and includes the `anthropic-version` header as well. The Analytics API key is an Enterprise Admin API key with the `read:analytics` scope, created in claude.ai by the primary owner of the Claude Enterprise organization.